Halfway through swapping certificates on a Claude Enterprise MCP tunnel, a payroll-software team was interrupted by a security alert. Now the engineer prints the certificate authority (CA) fingerprint, gets one value, and assumes that any other entry on the tunnel's page is suspicious.

The printed value can be incomplete, because the tunnel's proxy can use an old CA that the fingerprint command doesn't show. When checking the tunnel, add the old fingerprint from your records if both of these hold:

- A CA replacement failed or isn't finished, or a CA was lost.
- A proxy, including one on an added host, might still serve the old server certificate.

This team's replacement is unfinished and its proxy might still serve the old certificate, so the old fingerprint joins the list. The Owner helps with this step, then compares the list with **Certificates**. Revoking a CA still in use makes requests fail immediately.